**One offer of a recurring schedule**

An owner should hear about a recurring cadence for their business snapshot a single time, and only after receiving a snapshot they found useful. Anthropic's small-business plugin gives Claude that instruction along with the words "Don't ask twice." The scheduling being offered is treated as something the skill itself has, so it does not justify creating a separate command. These rules come from the business-pulse skill.